Drawing a custom layout, authorizing the app and, optionally, managing meetings are the three jobs that the Zoom plugin's Immersive Experiences guide assigns to separate skills. Meeting management is the optional one and goes to `zoom-rest-api`. Authentication and authorization go to `oauth`. The layout work, done through the Zoom Layers API, belongs to the skill that this Claude plugin guide lists as primary and places at the start of its skill chain: `zoom-apps-sdk`.